Oskar, a staff engineer, wants his Claude Code sessions to stay within a 200K context window even on models that can hold far more. He also wants that limit to survive a switch to another Claude model.

The control for this is `CLAUDE_CODE_DISABLE_1M_CONTEXT`. Claude Code 2.1.223 (August 6, 2026) changed it to hold every Claude model with a native 1M context window to 200K. Before that release it applied only to a fixed list of models.

The limit is enforced through auto-compaction, which compacts the conversation automatically as it grows. For that reason the same release added a startup warning that appears when auto-compaction isn't holding the session to 200K. If Oskar sees the warning as Claude Code launches, his session is not being kept to the 200K limit he asked for.